An integration engineer is documenting his company's TRES Finance setup. He wants separate lists of what can be viewed and what can be changed, both for the organization as a whole and for each blockchain or exchange.

The TRES MCP has an `introspect` tool for discovering fields and their types, and the tres-settings-management skill in the TRES Finance plugin for Claude Code lists four calls to it:

```
introspect("OrganizationSettingsObjectType")
introspect("setOrganizationSettings")
introspect("PlatformSettingsObjectType")
introspect("setPlatformSettings")
```

`OrganizationSettingsObjectType` gives all readable org settings, and `setOrganizationSettings` gives all writable org settings with descriptions. `PlatformSettingsObjectType` gives all readable platform settings, and `setPlatformSettings` gives all writable platform settings with descriptions. The two names ending in `ObjectType` produce his lists of what can be viewed, while the two names starting with `set` produce his lists of what can be changed.